A scheduled job that copies new Claude organization events into a database has two questions on each run: when to stop, and where to resume later. The Compliance API's Activity Feed answers both in one response. While the job pages forward by `before_id`, the stopping point is the page whose `has_more` value is `false`, meaning real time has been reached. The value to save for the following run is the `first_id` on that same last page.